**Starting the capture of organization activity events**

Capture of organization activity events begins when an organization turns on the Compliance API. In the Claude API, one setting controls both things, so a single update starts event capture and activates the Compliance API together. That update is a call to Update Compliance Settings, `POST /v1/organizations/compliance_settings`, with the `state` body parameter set to `enabled`, written in object form as `{"type": "enabled"}`.